# Test plan: one library, five deployment targets

A shared library appends mid-conversation system messages (entries with `role` `"system"` inside the Messages API's `messages` array) for several product teams. This plan states which model and platform pairs the integration suite runs and which it skips.

**Targets**

- A: Amazon Bedrock (bedrock-runtime)
- B: Claude Platform on AWS
- C: Claude Models on Google Cloud (Google managed)
- D: Microsoft Foundry (hosted on Anthropic)
- E: Microsoft Foundry (hosted on Azure)

**Matrix**

| Model | Run on | Skip |
| --- | --- | --- |
| Claude Opus 5.5, Claude Opus 5, Claude Opus 4.8 | A, B, C, D, E | none |
| Claude Sonnet 5.6, Claude Sonnet 5.5 | A, B, C, D, E | none |
| Claude Haiku 5.5 | A, B, C, D, E | none |
| Claude Opus 5.6 | A, B, C, D | E |

**Baseline.** The first three rows hold the six models that support the feature on all five targets, so any of them can run the same scenario on each target.

**The skip.** Claude Opus 5.6 supports the feature on A through D and is not listed for Foundry hosted on Azure. Version numbers are a poor guide here: Claude Sonnet 5.6 is listed for target E, and Claude Opus 5.6 is not.

**Harness rule for target A.** Every case on bedrock-runtime calls InvokeModel. The suite has no Converse cases, because mid-conversation system messages are unavailable through Converse.

**Prompt rule for Claude Sonnet 5.6.** When a question asks for only a calculation's result, a system message with instructions or reference text right after it can lead to a wrong answer. Such cases put that text before the question in the same user message.